Under version 2.2 of the Anthropic Terraform project's Individual Contributor License Agreement (CLA), a contributor reserves all right, title, and interest in and to their contributions. The one stated exception is the license that the agreement itself grants, which goes to Anthropic, PBC and to recipients of software distributed by Anthropic, PBC.